**Arguments shared by every `client.messages.create` call in the tutorial's agentic loops**

`client.messages.create` receives the same four arguments throughout the hand-written agentic loops (tools run repeatedly until Claude stops requesting them) in Anthropic's tool-using agent tutorial. That covers the first request and those inside the `while` loop.

```python
client = anthropic.Anthropic()

response = client.messages.create(
    model="claude-opus-5-6",
    max_tokens=1024,
    tools=tools,
    messages=messages,
)
```

`tools` holds the tool definitions and `messages` the conversation history. The single-tool Python version also adds `tool_choice={"type": "auto", "disable_parallel_tool_use": True}`.